Code that needs the ID of a chat just deleted through Anthropic's Compliance API will find the same string in two fields of the response:

```json
{
  "claude_chat_id": "<ID of the deleted chat>",
  "id": "<ID of the deleted chat>"
}
```

The two values never differ, so switching from one field to the other changes nothing about the ID that is read. The field to use is `claude_chat_id`. The other one, `id` on the `ChatDeleteResponse` object, is marked deprecated.